An operations manager at a medical billing firm wants to warn her teams about what disappears when the Primary Owner enables HIPAA in their Claude Enterprise organization for the first time. Staff rely on linked tools and overnight cloud jobs.

Enabling HIPAA for the first time also applies the unified HIPAA configuration. Every change of the move from the chat-only configuration applies, with these differences:

- All connectors, built-in integrations, and desktop extensions turn off, and some default connectors are removed. Network egress turns off too.
- Cloud sessions, Remote Control, and cloud scheduled tasks turn off, even if they were on.
- Only unified Claude, which combines chat and Cowork, can stay on, with code execution, if members could already use it.
- Computer use, feedback, ratings and surveys, sharing chats outside the organization, and some other features become unavailable.

This can't be undone from organization settings.